A release manager's team follows a strict commit message format. After each Claude Code session, he edits commits by hand to strip the attribution line, and he would also prefer that Claude Code not supply its own guidance on commits and pull requests.

Two Claude Code settings replace the manual cleanup, and they do different things. The `attribution` setting changes or removes the commit and pull request attribution lines, such as the `Co-Authored-By` trailer, which Claude Code adds to the conversation as context on its own. Setting `includeGitInstructions` to `false` removes Claude Code's built-in commit and pull request instructions. For the trailer alone, he sets `attribution`. To drop the built-in instructions, he sets `includeGitInstructions` to `false`, and he can write his team's commit format in CLAUDE.md, the file for persistent project instructions.